**Anchoring the `file` regex in `manifestDeps`**

The `file` value in a `manifestDeps` entry, part of a Claude Code plugin's `relevance.signals` in `marketplace.json`, is a regular expression that selects a package manifest by its path. That path is typically absolute, so the expression should be anchored at its end with `$` and not at its start. Claude Code doesn't normalize separators for this signal, so a Windows path keeps its backslashes. The following value accepts either separator:

```json
"file": "[/\\\\]package\\.json$"
```